**A Pairing Session: Moving Agent Skills from the Messages API to Managed Agents**

Priya had a service that produced slide decks with an Agent Skill, a reusable package of instructions and resources that Claude applies when relevant. She asked her colleague Tomás what would change if the team rebuilt it on Managed Agents.

**Tomás:** How does the Skill get in today?

**Priya:** Each Messages API request has a `container.skills` list, with one entry per Skill giving its `type` and `skill_id`. We also send the code execution tool.

**Tomás:** Do you know why that tool is required?

**Priya:** The Skills run inside its container, so the Messages API needs both pieces.

**Tomás:** Managed Agents is configured differently. You put skills in the agent's `skills` array. The alternative is to keep them in a GitHub repository, mount it on the session, and load them from that.

**Priya:** We call Claude through Claude Platform on AWS. Does that limit us?

**Tomás:** It doesn't. Claude Platform on AWS offers Skills through both the Messages API and Managed Agents, for all models. The same holds on the Claude API and on Claude Models on Google Cloud (Anthropic managed).

**Priya:** We may also switch from `claude-sonnet-5-5` to `claude-opus-5-6`.

**Tomás:** Skills are available on every model, so both of those support them.

Priya's migration ticket ended up with one open decision: whether to attach the deck Skill in the agent's `skills` array or load it from a repository mounted on each session.